**Suppose the model response stalls completely mid-call on self-hosted Claude Managed Agents. Does the server sit there for the full 20 minutes?**

Not on one attempt. `limits.stream_idle_timeout` (`CMA_LIMITS__STREAM_IDLE_TIMEOUT`) gives up an attempt whose response delivers nothing for `5m`, the default. It measures silence, so it doesn't end an attempt that keeps delivering output.

The 20 minutes you have in mind is `limits.model_call_timeout` (`CMA_LIMITS__MODEL_CALL_TIMEOUT`), default `20m`. It bounds how long one model call can run, retries included, and the server cancels the call when that time is up. A retry doesn't get a fresh 20 minutes. Adjust the first setting to change how much silence one attempt tolerates, and the second to change the total time for the call.